**My Ruby calls to the Claude API sometimes die without connecting. What exception family should I catch, and how do I find the real reason?**

Catch `Anthropic::Errors::APIError`. The Anthropic Ruby SDK raises one of its subclasses both when it can't connect to the API and when the API answers with a 4xx or 5xx error.

For failed connections and timeouts, look at `Anthropic::Errors::APIConnectionError` or its subclass `APITimeoutError`. Their `cause` contains the underlying exception:

```ruby
anthropic = Anthropic::Client.new
begin
  anthropic.messages.create(
    max_tokens: 1024,
    messages: [{role: "user", content: "Hello, Claude"}],
    model: Anthropic::Model::CLAUDE_OPUS_5_6
  )
rescue Anthropic::Errors::APIConnectionError => e
  puts e.cause
end
```

Since `APITimeoutError` inherits from `APIConnectionError`, this one `rescue` covers timeouts too.